A furniture-assembly instruction translator is launching 14 country sites, and the plan gives each one its own return address after Claude approval, ending in `#linked` so the page scrolls to a banner.

Two Claude Platform OAuth (beta) rules block that plan. An app can register up to 10 redirect URIs, the addresses a browser returns to, and none may contain a fragment such as `#linked`. The sites need to share 10 or fewer fragment-free HTTPS callbacks, for instance a single `https://app.example.com/callback`.

An unregistered address also hides failures from the app. `auth.claude.com` sends errors to a `redirect_uri` only when it matches a registered URI. For any other value it doesn't redirect the browser, so the site's error handler never runs.